Reviewing a C# dispatch assistant for a tow-truck company, Noor notices that every call goes through the beta client and sends opt-in headers added long ago. She can't tell which ones the next model still needs.

The `claude-api` skill in Claude Code does this cleanup during `/claude-api migrate`. It removes beta headers that the target model doesn't require, for example `effort-2025-11-24`, `fine-grained-tool-streaming-2025-05-14` and `interleaved-thinking-2025-05-14`. It also switches calls from the beta client back to the standard one. In Noor's C# code:

```text
client.Beta.Messages.Create() → client.Messages.Create()
```

Other SDKs get the equivalent change. `client.beta.messages.create()` becomes `client.messages.create()`. Go code ends up on `client.Messages.New()`, Java on `client.messages().create()`, and PHP on `$client->messages->create()`.